**Q: Evaluating the centralized management beta for Claude Enterprise. What doesn't it do yet?**

Three limits apply during the beta of centralized management, which gives your company's parent organization a console at admin.claude.com.

First, you can't create new child organizations (individual Claude organizations under the parent) yourself. New ones go through your account team, and there's no self-serve option.

Second, billing stays as it is. Invoicing doesn't change when you enroll.

Third, Claude Platform organizations bought through the AWS or Azure marketplace can't join a parent organization. A Claude Platform organization bought directly from Anthropic can be a child organization, so check how each one was purchased before planning your structure.